# Case Walkthrough: Reviewing Training Data with Claude on iOS

Devin lives in the US, has a Max plan and is preparing for a half-marathon. He qualifies for the health features in the Claude iOS app, a beta offered to US users on Pro, Max and Ultra plans.

He opens with, "How have my runs been trending this month?" Because he has never shared health data with Claude, a permission prompt appears, and he chooses to allow access to Apple Health. Claude analyzes his workouts, a category covering type, duration, distance, heart rate data and calories burned. A native iOS line chart in the conversation tracks his pace over time, and he taps a point to see more about it.

His next request is, "Compare my workout consistency this month versus last month." Comparing activity across days or weeks is what bar charts are for, while progress indicators show goals and milestones.

Devin then mentions feeling tired and asks Claude to look further. With permission, five more categories are readable:

- **Sleep:** total time, stages, time in bed, efficiency
- **Activity:** steps, distance, flights climbed, active calories, exercise minutes, move and stand hours
- **Vitals:** heart rate, resting heart rate, HRV (heart rate variability), blood pressure, respiratory rate, blood oxygen
- **Nutrition:** calories, macronutrients, water intake, and micronutrients if tracked
- **Body measurements:** weight, height, BMI, body fat percentage

Claude can point out patterns here, but it is not a medical device and cannot give medical guidance, so Devin takes the tiredness to a licensed professional.

One setting affects what carries forward. Claude doesn't save health information to memory by default. If Devin turns on **Include sensitive topics in memory**, Claude may remember health-related context from his conversations.